A developer at a seed-catalog company writes a Python process that runs an agent's tools on a company server. She authenticates the SDK client and assumes the credential setup is finished:

```python
import os
from anthropic import AsyncAnthropic
from anthropic.lib.environments import EnvironmentWorker

environment_key = os.environ["ANTHROPIC_ENVIRONMENT_KEY"]
client = AsyncAnthropic(auth_token=environment_key)
```

For a Claude Managed Agents self-hosted environment, this is half of the pattern. `EnvironmentWorker`, the SDK helper that polls for work and executes tools, takes the key as well. When constructing it, she passes the same `sk-ant-oat01-...` value as `environment_key=environment_key`. One key therefore appears in two places.

The TypeScript names are `authToken` on the client and `environmentKey` on the worker. The helper exists only in the Python, TypeScript and Go SDKs. The key comes from "Generate environment key" in the Console and belongs in a secrets manager; such keys don't work on Claude Platform on AWS.